A site reliability engineer's phone keeps having trouble reaching the Claude Code sessions on his workstation, and the normal terminal output doesn't tell him enough.

He runs Remote Control in server mode with `claude remote-control`, which has three logging options:

- `--verbose` shows detailed connection and session logs.
- `--debug-file <path>` writes debug logs to the given file.
- `-d` or `--debug[=<filter>]` turns on debug logging for the server, optionally filtered by category. It requires Claude Code v2.1.282 or later.

A filter may be passed only in the `=` form, attached to the flag:

```bash
claude remote-control --debug=bridge:api,bridge:work
```

To keep the logs for later reading, he uses a file:

```bash
claude remote-control --debug-file ./rc-debug.log
```

These flags follow `remote-control` on the command line. Remote Control itself needs a claude.ai sign-in on an eligible subscription plan, not an API key.